Fatima organizes an annual conference. She told Claude to "help with the event," and it reacts when something stalls, but she had hoped it would also suggest what to do next.

What is missing is a goal. In Claude Tag, where Claude can run an ongoing job in a team's channel, the goal of that job is the channel's north star: one measurable outcome, set by a person. "Help with the event" can't be measured, and a list of five aims isn't one outcome. Something like "every speaker slot is confirmed by the print deadline" is a single result that can be checked.

Setting it is Fatima's job. She posts the goal in the channel, along with what Claude owns and which decisions to check with her. With a goal to work toward, Claude can propose work, not only respond when something is stuck.